**Q: I'm new to plugins and noticed "motion-title-cards" inside the MegaScenes Video Generator plugin. When does it come into play, and what would Claude do with my text?**

The motion-title-cards component is meant for the case where a person wants animated text cards delivered as a finished MP4 video. It is one of two components in Video Generator, the MegaScenes plugin in the Claude marketplace. Its instruction to Claude has two parts: render the person's supplied titles and supporting sentences with MegaScenes, and give them the file link. For example, someone who provides several titles, each with a supporting sentence, and asks for them as an animated video fits this case. The text to be rendered is what the person supplied, and what they receive is a link to the file.